**Q: Can a Zoom chat message hold more than plain text? I'd love a dropdown and a couple of buttons in mine.**

It can if you send it through the Zoom Chatbot API, the integration type that posts as your bot. The `build-zoom-team-chat-app` skill in the partner-built Zoom plugin says the Chatbot API supports rich cards, meaning messages that contain buttons, forms, dropdowns and images. The skill lists rich cards under the Chatbot API and picks that API for creating messages with buttons or forms. It also points to a card component reference at `references/message-cards.md`, with examples for handling button clicks in `examples/button-actions.md` and processing form data in `examples/form-submissions.md`.